Marcus, a platform engineer, has three kinds of instructions for his coding assistant. Some apply to one service that his whole team works on. Some cover a large repository holding many packages. A few are personal preferences that he wants on every project he touches. He needs to know where each set belongs.

Claude Code reads project context from a configuration file named CLAUDE.md, and Anthropic's November 2025 guide to these files lists three places it can live:

- The repository root, to share the file with a team.
- Parent directories, for monorepo setups, where multiple projects sit in one repository.
- The user's home folder, to apply it universally across all projects.

Marcus puts the service's rules in its repository root, the monorepo's shared rules in a parent directory, and his own preferences in his home folder.